**Q: I'm new to Claude Cowork. If I mention our wiki or our repos in a prompt, does Claude just get into them automatically?**

No. Each tool you want Claude to use needs its own connector, which you add. A connector is what lets Claude work directly with one of your systems, and you remain in control of the permissions and access. For writing a design doc in Claude Cowork, for instance, you would add the Atlassian Rovo connector to reach Confluence, the GitHub connector to read code, and optionally the Notion connector. Claude is more powerful when it works directly with your systems, so connect the ones that hold your past RFCs and code before you run the prompt.